At the end of each month, a research analyst lists the Confluence content she worked on, and she is tired of retyping her account and the dates. Confluence Query Language (CQL), the query syntax of Confluence's v1 search endpoints, has functions that stand in for those values. The confluence plugin's API reference in Anthropic's claude-tag-plugins repository shows this example:

```
contributor = currentUser() AND lastmodified >= now("-30d")
```

Here `currentUser()` replaces her account, and `now("-30d")` is a relative time, so the same query works next month without edits.

Time functions include `now()`, relative forms such as `now("-7d")`, `startOfDay()`, `startOfWeek()`, `startOfMonth()`, `startOfYear()` and `endOfDay()`, among others. Functions for content and spaces include `currentContent()`, `currentSpace()`, `favouriteSpaces()`, `recentlyViewedContent(limit, offset)` and `recentlyViewedSpaces(limit)`.